**Q: Can you walk me through how Clay gets from a prospect's name to an email that mentions something they actually said publicly?**

Yash Tekriwal, Clay's Head of Education, described a two-step example in Anthropic's case study on the sales outreach platform. First, Claygent, Clay's AI research agent, uses Claude to scrape the public web for the prospect's thought leadership, such as podcast appearances, blog posts and media mentions. Second, it works from a tailored prompt that includes instructions on tone and examples of good copy, and it generates a highly personalized email referencing that thought leadership. Tekriwal did not name a Claude version for this example, though Claude 3 Haiku was a top choice among Clay customers.